Apify is listed as a connector in the Claude marketplace, at claude.com/marketplace/plugins/apify-connector. The listing page offers an "Add to Claude" link for adding the connector. Its stated purpose is to extract data from any website with the thousands of scrapers, crawlers and automations on Apify Store, which is Apify's marketplace of such tools.